A backend engineer is chasing a bug that appears only in his deployed Convex app, and he wants Claude to inspect the real tables and logs. The MCP (Model Context Protocol) reference in the claude-automation-recommender skill, part of the Claude Code Setup plugin, describes Convex MCP for this purpose. It is run with:

```
npx convex mcp start
```

According to the reference, the server lets Claude introspect the live deployment, including tables, function specs, env vars and logs, and execute queries and mutations against it. It does so through tools such as `tables`, `function-spec`, `data`, `run-once-query`, `logs` and `env list/set/get`. The engineer should note that this access reaches the live deployment and includes mutations and setting env vars, beyond reading.